To keep a cost-cutting project on a Claude app from looping through prompt edits that never reduce the bill, decide before the cleanup what failure looks like. The commitment reads: "if the cleaned prompt does not come in under a named cost bar, the prompt lever is exhausted here, say so." A round with no win then ends in a written finding and the search leaves prompt editing behind. This advance commitment is the pre-registered falsifier.